Some Claude Agent SDK runs, such as a demo script, should stand on their own and leave the user's settings and the project's settings unloaded. In Python, that behavior comes from giving `ClaudeAgentOptions` an empty list for `setting_sources` and handing the options to `query()`:

```python
from claude_agent_sdk import ClaudeAgentOptions, query

opts = ClaudeAgentOptions(max_turns=1, setting_sources=[])
async for msg in query(prompt="Write a haiku about merge conflicts.", options=opts):
    print(msg)
```